**Q: My understanding is that the approval requests drafted by the escalation-flagger skill are meant to stand alone, so our GC never has to open the agreement before answering. Is that right?**

Yes. The escalation-flagger skill, part of the commercial-legal plugin in Anthropic's claude-for-legal repository, sets exactly that standard for the message it drafts: "The approver should be able to decide from the message alone." The response it is written to prevent is "let me pull up the contract." The draft supports this by carrying an exact quote of the contract language, a quote from the team's playbook, the available options and a recommendation, all inside the message itself.